**Making Claude Code stop prompting for API credits**

*I decline the API credit offer every time I hit my Max limit. Can I get rid of the prompt entirely and guarantee that only my plan is used?*

Yes, with two changes. First, sign out and back in from your terminal:

```
claude auth logout
claude auth login
```

Authenticate with only your Pro, Max, or Ultra plan credentials, and don't add any Claude Console credentials during login. Claude Code then uses your plan instead of API credits and no longer prompts for them at your limits.

Second, check usage credits, the separate option for continuing past plan limits. Claude Code can still use them if they're on. Turn them off in Settings > Usage to use only your plan allocation.